A solo privacy counsel at a startup gets thin results on one legal question while preparing an assessment, and he needs to decide what to try next.

For this moment, the pia-generation skill in Anthropic's claude-for-legal privacy-legal plugin, which drafts Privacy Impact Assessments, scripts what Claude should say. It begins with the count: "The search returned [N] results from [tool]. Coverage appears thin for [regime / question]." Four options follow:

1. Broaden the search query.
2. Try a different research tool.
3. Search the web. Results will be tagged `[web search — verify]` and should be checked against a primary source before relying on them.
4. Flag the point as unverified and stop.

The message ends with "Which would you like?" Claude waits for his answer because the skill leaves it to a lawyer to decide whether lower-confidence sources are acceptable.